# An annotated listing of Claude Code session data

A developer curious about disk contents looks through `~/.claude` and notes these paths, shown with placeholders:

```
projects/<project>/<session>.jsonl
projects/<project>/<session>/subagents/
projects/<project>/<session>.orphaned-<timestamp>-<suffix>.jsonl
projects/<project>/<session>.jsonl.superseded-<timestamp>
usage-data/report.html
plans/
tasks/
paste-cache/
dev-mods/<session>/
feedback-bundles/
```

**The transcript and its subagents.** The first file is the conversation transcript. It records messages, tool calls and tool results, and also the system prompt, tool definitions and parameters of the requests Claude Code sent the model. The `subagents/` folder stores subagent transcripts in that same format, and it is removed together with the parent transcript when the parent ages out.

**The two longer file names.** An `orphaned` or `superseded` file is a previous transcript for the session, which Claude Code set aside where it might otherwise have overwritten or deleted it. Neither kind shows up in the session picker.

**Output of commands and modes.** `usage-data/` belongs to `/insights` and contains the report, its timestamped copies and cached per-session analysis data. Plan mode files are in `plans/`, task lists in `tasks/`, the contents of large pastes in `paste-cache/`, and mods Claude wrote during a session in `dev-mods/<session>/`.

**The feedback folder.** `/feedback` writes here on third-party providers or when no Anthropic credentials are configured. The files are redacted transcript archives intended for the user's Anthropic account team.

Everything in this listing is on one schedule. Claude Code deletes it after `cleanupPeriodDays`, the retention setting whose default is 30 days, provided it can safely determine that period.